A consultant sets up Claude for several clients, each on a different cloud. She has a model list that works for a client on Vertex AI and plans to paste it unchanged into the configuration for a client on Bedrock.

The list needs editing first. In Claude Desktop on 3P, entries in `inferenceModels` (the key that lists the picker's models, since version 1.2581.0) must use the provider's exact model ID, and the form differs by provider:

- **Vertex:** the publisher ID, such as `claude-sonnet-5`.
- **Bedrock:** the inference-profile ID, such as `us.anthropic.claude-sonnet-5`.
- **Foundry:** the deployment name.
- **Gateway:** the ID that its `/v1/models` endpoint returns.

For the Bedrock client, her entry becomes:

```json
[{"name": "us.anthropic.claude-sonnet-5"}]
```

The same rule holds whether an entry is a plain string or an object with `name`.